Savings of 20 to 40 hours per week per person, and a team consensus that productivity had doubled, came out of an internal poll at a software startup using Claude Enterprise and Claude Code. Among the answers, one employee said that two weeks of work got done in a single week, while a colleague put their usage at 40 hours weekly in Claude Code and another 15 to 20 in Claude Enterprise. The team surveyed was that of AirOps, the AI search visibility and content company.